The marketing-claims-review skill, in the product-legal plugin of Anthropic's claude-for-legal repository, tells Claude to apply the comparative claims policy stored in the plugin's configuration file:

```
~/.claude/plugins/config/claude-for-legal/product-legal/CLAUDE.md
```

Comparative claims are ones that name or imply a competitor. If the policy for them is "never", Claude is to flag all of them. If it is "allowed with substantiation", Claude is to check whether the substantiation exists.